"A reader who verifies everything verifies nothing" is the reason given for avoiding one blanket "verify" label on legal citations; distinct tags show where the real checking effort lies. Accordingly, a citation the user supplied stays `[user provided]`, one found by web search stays `[web search — verify]`, and one retrieved by a tool retains `[Westlaw]`, `[issuing authority site]` or the name of the MCP tool. Removing or merging these tags is forbidden by dsar-response, the Data Subject Access Request skill in Anthropic's privacy-legal plugin.